`path.join(__dirname, ...)` should never appear in an ES module (ESM) `.ts` file, including one that loads local files for Claude API requests through the TypeScript SDK. Neither `__dirname` nor `__filename` is defined in ES modules. The failure shows up at runtime, where using either one throws `ReferenceError: __dirname is not defined`.

```typescript
// Wrong in an ESM .ts file: throws at runtime
const data = fs.readFileSync(path.join(__dirname, "sample.png"));
```